**My tool jobs run for several minutes. Is it safe to use message threads with async tools in the Claude Messages API?**

The risk is that the job lasts longer than the thread. A message thread is short-lived, so an async tool call that runs for minutes can outlive it. When you then send the late result (a result delivered for a call that you first reported as still running), that request returns a 404 error.

Decide based on how often this would happen. If most of your late results would arrive after the thread is gone, send the conversation without `thread`. If it would happen only occasionally, you can stay on threads and recover by replaying the conversation from your own copy in a new create request that includes the result.